Go ahead, stop, or test later: each model in an Amazon Bedrock account being prepared for zero data retention (ZDR), other than Claude Fable, gets one of these verdicts before the retention mode changes. Finding `none` in `allowed_modes` means the account can use that model with ZDR. Its absence means you leave the mode as it is and contact your Anthropic account team. A model the lookup can't find is tested once the mode is set. The lookup is the `bedrock-mantle` request that AWS's data retention guide titles "Check a model's effective mode and allowed modes".